The tax-season-organizer skill, one of the skills in Anthropic's Small Business plugin, states in its calculation assumptions which owners are subject to self-employment tax, abbreviated SE tax. It lists three groups: sole proprietors, single-member LLCs and partners. The list appears in the skill's reference file `calculation-assumptions.md`, which documents the math for quarterly estimated tax calculations.